The setup token serves one step in a Claude Enterprise MCP (Model Context Protocol) tunnel: the `setup` component uses it to add a certificate authority (CA) to the tunnel. `setup` creates that CA along with the server certificate that it signs for the proxy, `mcp-proxy`. Once the CA has been added, Anthropic is able to verify the proxy's certificate.